**Q: I join Compliance API plugin preference events to my plugin table on `plugin_id`, and some rows drop out. Why is the ID sometimes missing?**

The field is optional and nullable. In a `plugin_installation_preference_updated` activity from GET `/v1/compliance/activities`, recorded when an org admin changes a plugin's installation preference, `plugin_id` identifies the plugin that had that name in that marketplace when the change was made.

It may be null or absent in two situations. The activity may have been recorded before the field was introduced, or the plugin could not be found, for example because it had already been deleted. The activity's `marketplace_id` and `plugin_name` are non-optional strings, so they still describe the plugin on rows that have no ID.